Kwame's service imports helpers from the MCP library, yet that library isn't listed in his project's dependencies. It works only because it comes along with the agent package he installed. He wants to know whether the arrangement will survive the next upgrade.

It won't. Release 0.3.340 of the Claude Agent SDK for TypeScript deprecated the peer dependency `@modelcontextprotocol/sdk` (MCP SDK v1). It announced that a 0.3.x release, 7 days or more after 0.3.340, replaces it with `@modelcontextprotocol/server` `^2.3.0` (MCP SDK v2).

The same release deprecated imports from `@modelcontextprotocol/sdk` in an app that does not declare it, because the release with the v2 peer removes the package. Kwame should add `@modelcontextprotocol/sdk` to his own dependencies now, so that his imports still resolve after that release.